**Q: Getting a 403 when updating a Claude Tag Slack channel. That always means the same thing, doesn't it?**

It doesn't. The Claude API's beta Update Slack Channel endpoint (`POST /v1/organizations/claude_tag/slack_channels/{id}`) has four distinct error codes that come with HTTP status 403:

- `api_key_scope_missing`
- `claude_tag_writes_not_enabled`
- `compliance_configuration_restricted`
- `organization_level_scoped_api_key_required`

To learn which one you hit, read `error.details.error_code` in the response body. Branch on that value in your error handling instead of treating every 403 alike, and include it when you report the problem to a colleague. Beyond these four codes, the endpoint can also return the general HTTP errors that any Claude API method can return.